**Total beginner with workload identity federation here. Could someone show me what the JSON for a new rule on the Claude API looks like?**

A federation rule lets tokens from an outside OIDC issuer be exchanged for Anthropic OAuth tokens that act as a service account. You create one with `POST /v1/organizations/federation_rules`, using an OAuth token with the `org:admin` scope, and a body like this:

```json
{
  "issuer_id": "fdis_01SDCCSbTxrXDpWc1phhtcfK",
  "match": {
    "claims": {
      "repository_id": "123456789",
      "repository_owner_id": "987654321"
    }
  },
  "name": "prod-deploy-pipeline",
  "oauth_scope": "workspace:developer",
  "target": {
    "service_account_id": "svac_01SDCCSbTxrXDpWc1phhtcfK",
    "type": "service_account"
  },
  "workspace_id": "wrkspc_01AbCdEfGhJkLmNpQrStUvWx"
}
```

The issuer and service account must already exist in your organization, or the call fails with 400. `name` is a slug that must be unique in the organization, and `workspace_id` is required unless `applies_to_all_workspaces` is true.